Linked customers, meaning organizations already connected to your live Linked billing app (Claude Platform OAuth, beta), keep their connection while Anthropic reviews a change such as a new name. Requests you bill to them continue to work. They also see the edit right away, because it takes effect once the Claude Console saves it. Unlinking is the risk: until Anthropic approves the change, a customer who has unlinked can come back only through a person on the app's **Test users** list.